**`MessageStream#close` (Anthropic Ruby SDK)**

`stream.close` aborts the request behind a `MessageStream`, the object that `client.messages.stream` returns in the Anthropic Ruby SDK. Use it to shut the stream prematurely. It is one of three ways the underlying HTTP stream ends: the SDK also cancels it when the `MessageStream` has no events left, and when you call `break` while consuming it.

```ruby
stream = anthropic.messages.stream(
  max_tokens: 1024,
  messages: [{role: :user, content: "Say hello there!"}],
  model: :"claude-sonnet-5-6"
)
stream.close
```